The keys allowed on a `fallbacks` entry, in the Claude API's server-side fallback beta, are `model`, `max_tokens`, `thinking`, `output_config` and `speed`. Adding any other key returns a 400 error, and `thinking` on an entry can't use the type `between_tools`. An attempt is built from the original request plus its own entry, with nothing inherited from other attempts. As a result, `messages`, `system`, `tools`, `tool_choice` and the remaining fields reach each fallback model unchanged.